**When Claude opens a file through a symlink, which path does Claude Code compare with my permission rules, the link or the real file? And does Windows count?**

It checks both. Whenever a file path that Claude requests passes through a symlink, the Claude Code permission check looks at two paths: the path as Claude requested it, and the file that the path resolves to.

Windows is included. The two-path check applies to symbolic links on macOS, Linux, and Windows, and on Windows it also covers directory junctions.

The two kinds of rule use these paths differently. An allow rule needs the requested path and the resolved file to match, while a deny rule takes effect as soon as one of them does.